# Decision Guide: Organization Level or Workspace Level in the Anthropic Go SDK

Rate limits appear in two places in the Anthropic Go SDK, and compliance settings have a service of their own directly under `client.Organization`. Pick the method by asking what scope you need and whether you are reading or writing.

**You want to see the organization's rate limits.** Call `client.Organization.RateLimits.List` with an `anthropic.OrganizationRateLimitListParams` query. It sends GET /v1/organizations/rate_limits and returns `*pagination.PageCursor[anthropic.OrganizationRateLimit]`.

**You want to change an organization-level rate limit.** `client.Organization.RateLimits` offers nothing for this, because `List` is its only method.

**You want to see one workspace's rate limits.** Call `client.Organization.Workspaces.RateLimits.List` with the workspace ID and an `anthropic.OrganizationWorkspaceRateLimitListParams` query. The request is GET /v1/organizations/workspaces/{workspace_id}/rate_limits, and the result is `*pagination.PageCursor[anthropic.WorkspaceRateLimit]`.

**You want to change a workspace rate limit.** Use `client.Organization.Workspaces.RateLimits.Update`. The string after the context identifies the rate limit and not the workspace. It is followed by `anthropic.OrganizationWorkspaceRateLimitUpdateParams`. The SDK sends POST /v1/organizations/workspaces/{workspace_id}/rate_limits/{rate_limit_id} and returns `*anthropic.WorkspaceRateLimit`.

**You want to read or change the organization's compliance settings.** `client.Organization.ComplianceSettings.Get` takes the context alone, with no ID and no params, and sends GET /v1/organizations/compliance_settings. `Update` posts an `anthropic.OrganizationComplianceSettingUpdateParams` body to that path. Each returns `*anthropic.OrganizationComplianceSettings`.

| Service under `client.Organization` | Read | Write |
|---|---|---|
| `RateLimits` | `List` | none |
| `Workspaces.RateLimits` | `List` | `Update` |
| `ComplianceSettings` | `Get` | `Update` |